# Why `/tui` sometimes refuses to switch renderers in Claude Code

Claude Code's `/tui` command chooses the renderer: `/tui fullscreen` turns on fullscreen rendering, and `/tui default` switches back. Changing the renderer requires Claude Code to restart its own process, and this explains the command's refusals. When a restart would lose something, Claude Code declines to restart, leaves the renderer as it was and saves nothing.

Two situations cause a refusal, and each has its own message.

**Running background work.** A background shell or a subagent would be abandoned by a restart. In that case Claude Code shows `Cannot switch renderers while work is running in the background`. The condition is temporary: let the work finish, or stop it with `/tasks`, and then run `/tui fullscreen` or `/tui default` again.

**Restrictions that can't be passed on.** Some sessions carry limits that Claude Code has no way to hand to the restarted process. The message here begins `Cannot switch renderers in this session`, names the restrictions it found in parentheses, and states that nothing was changed:

```text
Cannot switch renderers in this session — it has restrictions a restart can't carry over (permission rules set for this session only). Nothing was changed. Running /tui fullscreen in a session started without them switches every later session too.
```

The remedy is to run `/tui fullscreen` or `/tui default` in a session that was started without those restrictions. Claude Code saves the `tui` setting there, so later sessions use the chosen renderer as well.

Versions before v2.1.234 handled the second situation differently. They restarted anyway, and the relaunched session ran without the restrictions.